# Decision guide: temporary or permanent ban in the claude-tag-plugins community

The Code of Conduct of the GitHub repository anthropics/claude-tag-plugins makes community leaders responsible for clarifying and enforcing its standards and for taking appropriate and fair corrective action. Its two most severe consequences are the Temporary Ban (level 3) and the Permanent Ban (level 4).

**Is the violation serious?** A serious violation of community standards, including sustained inappropriate behavior, fits the Temporary Ban. For a specified period, the person is barred from any interaction or public communication with the community. No public or private interaction with the people involved is allowed in that time, which includes unsolicited interaction with those enforcing the Code.

**Has the person broken the terms of a temporary ban?** That may lead to a permanent ban.

**Is there a pattern?** A demonstrated pattern of violating community standards fits the Permanent Ban, which ends any public interaction within the community. Such a pattern includes sustained inappropriate behavior, harassment of an individual, or aggression toward or disparagement of classes of individuals.

**What commitment is being enforced?** Members, contributors and leaders pledge a harassment-free experience for everyone, whatever their race, religion, nationality, ethnicity, age, body size, personal appearance, visible or invisible disability, sex characteristics, gender identity and expression, sexual identity and orientation, education, level of experience or socio-economic status. They further pledge to act in ways that contribute to an open, welcoming, diverse, inclusive and healthy community.

**What about the contributions themselves?** Leaders also have the right and responsibility to remove, edit or reject comments, commits, code, wiki edits, issues and other contributions that do not align with the Code, giving reasons for moderation decisions when appropriate.